**Where do I upload my workflow definition for a Managed Agent? I assumed I'd author the steps myself, like a pipeline file.**

The author is the agent. In Claude Managed Agents (beta), a *workflow* is a program that the agent itself writes. It runs many agents in phases and combines what they return. The server then executes that program in the background, and the execution is called a *workflow run*.

Your part is configuration: enable dynamic workflows in the agent's `multiagent` field with `{"type": "multiagent_20261001", "workflows": {"type": "enabled"}}`, and add a `system` prompt line that says when a run should start. You can also list existing agents in `workflows.predefined_agents` for the workflow to use. Each agent in a run consumes tokens, so set a session budget. The type isn't available on Amazon Bedrock.